**Q: Our team uses Claude internally, and we also want to offer Enterprise Frontier Safeguards to customers. I figured one workspace for us and one for them would keep things separate. Good enough?**

Separate workspaces inside a single organization aren't enough. A company offering Enterprise Frontier Safeguards (EFS) on Claude Platform keeps its customers' traffic in one organization and its own internal use of Claude in a different organization. The setup steps on the **Enterprise Frontier Safeguards** card in the Verification Portal (portal.anthropic.com) can create that internal organization or link an existing one. Be sure you pick the right one, since the link can't be undone.